# Review Checklist for Anthropic Terraform Provider Changes

Use these questions when reviewing a change to a configuration that uses the Anthropic Terraform provider, which is in public beta.

**Does the block identify the right organization?** When `platform` is `anthropic`, `organization_id` is required, and on every other platform it isn't allowed. Compare the UUID with the one shown in the Claude Console settings or by `ant auth status`. The provider stops if the credentials belong to another organization, so pay attention to a value of `unchecked`, which turns that check off.

**Is the AWS role narrow enough?** For Claude Platform on AWS, the provider's documentation calls for an IAM role limited to the workspaces and actions that the configuration needs. The role should allow `aws-external-anthropic:ListModels`, which lets the provider check `workspace_id`.

**Which beta values will be sent?** The provider-level `betas` argument is a list of strings. They go in the `anthropic-beta` header for every resource and data source that has a `betas` attribute, on top of the values in that attribute.

**Is a move out of beta isolated?** When a resource switches from its beta type to the type without `beta_`, the plan should have nothing to add, change, or destroy, and it should be applied before any other change. A single exception exists: a resource with a value that the configuration marks as sensitive plans an update that changes nothing.

**Could a plan reveal a sensitive value?** Terraform doesn't carry `sensitive` marks across a change of type. Until the move is applied, a plan that changes or destroys that resource shows the old value.